A wine-cellar app looks up vintages on two producer sites. Its developer began pasting the permitted hostnames into a second file to filter what the pages themselves load. In a TypeScript driver for the Anthropic SDK's browser toolset (beta), no copy is needed: the request hook on the Playwright browser context can call the same `isAllowed` function that the URL policy applies to `navigate`.

```typescript
const ALLOWED_HOSTS = ["example.com", "iana.org"];
const SCHEME_PREFIX = /^[a-z][a-z0-9+.-]*:/i;

// An example, not a production policy.
function isAllowed(url: string): boolean {
  if (url.toLowerCase() === "about:blank") {
    return true;
  }
  const withScheme = SCHEME_PREFIX.test(url) ? url : `https://${url}`;
  const parsed = URL.parse(withScheme.replaceAll("\\", "/"));
  const host = parsed?.hostname ?? "";
  const listed = ALLOWED_HOSTS.some((name) => host === name || host.endsWith(`.${name}`));
  return (parsed?.protocol === "http:" || parsed?.protocol === "https:") && listed;
}

// In the driver class
await context.route("**/*", (route) =>
  isAllowed(route.request().url()) ? route.continue() : route.abort("blockedbyclient")
);
```

Adding a producer now means one edit. Three kinds of traffic never reach the hook: WebSocket handshakes, service-worker requests and redirect hops.